**Q: My create call errored, so the workspace doesn't exist, right?**

I was creating a workspace through the Claude Admin API while setting up Enterprise Frontier Safeguards (beta) storage, and got `workspace_created_incomplete`.

**A:** It does exist, so don't repeat the call. A second create would leave you with a second workspace. Do what the response's message says, which is usually to update the workspace whose ID is in `error.details.workspace_id`. There is one exception. If your organization has Legacy Zero Data Retention (ZDR) and the message says to update the workspace, archive that workspace and create a new one rather than updating it.